**Planning a big backlog without launching it all**

Letting a model plan many subtasks while only some execute at any moment takes two limits, and Anthropic's Python orchestration mode example (Claude Platform, `claude-opus-5-6`) keeps them apart. If a Workflow tool call lists more than the per-call ceiling, the surplus is skipped and the orchestrator is told how many were left out and to resubmit them in another Workflow call. That ceiling is `MAX_TOTAL_SUBTASKS`, which applies to each call and not to the session. Parallelism is governed by `MAX_CONCURRENT`, which the sequential PHP port ignores.

```python
if dropped > 0:
    joined = (
        f"(note: {dropped} subtasks beyond MAX_TOTAL_SUBTASKS={MAX_TOTAL_SUBTASKS} were not "
        "run; rerun them in a follow-up Workflow call)\n\n" + joined
    )
```